**A pairing session: the overlap phase of a no-gap MCP tunnel change**

Priya is teaching Tom the no-gap method for their Claude Enterprise MCP tunnel, which runs on one Docker Compose host. A second Compose project, whose name is in the shell variable `NEW`, already has a proxy that is listening. Tom starts its tunnel client.

```bash
docker compose -p "${NEW:?}" up -d && sleep 5 && docker compose -p "$NEW" logs tunnel-client
```

**Tom:** The log says `relay authenticated`. Is that enough?

**Priya:** Search it for `at capacity` too. We move on only when that line is absent.

**Tom:** It isn't there. Are members still on the old project?

**Priya:** Not necessarily. Now that this tunnel client is connected, both projects can receive a member's call.

**Tom:** I made a tool call from Claude and it worked. Can I stop the old project?

**Priya:** The old project may have taken that call. Keep calling until `docker compose -p "${NEW:?}" logs mcp-proxy` shows `request completed` with status `200` or `202`, and continue only if none of the calls fails.

**Tom:** My third call just failed.

**Priya:** Then this attempt is over. Run `docker compose -p "${NEW:?}" down` to remove the new project before any retry. A failed proxy check or tunnel client check would call for the same command.

**Tom:** Done. I'll fix the config file tomorrow, since the old project is still up.

**Priya:** Undo or correct it now. The first project uses the same files, and it would read the bad edit on its next restart.